**Q: A teammate told me the HTTP version of the Managed Agents MCP server won't even boot if the token is short. True?**

Your teammate is right. In the `managed-agents/mcp-server-typescript` quickstart from Anthropic's claude-quickstarts repository, the Streamable HTTP server, which is the version claude.ai connects to, refuses to start without a bearer token of at least 32 characters in `MANAGED_AGENTS_MCP_TOKEN`. The quickstart generates one with `openssl rand -hex 32` and appends it to `.env`:

```bash
echo "MANAGED_AGENTS_MCP_TOKEN=$(openssl rand -hex 32)" >> .env
```

Keep the value, because you enter it again as the Bearer token when you add the server to claude.ai as a custom connector.